Over 1,700 law firms were running on one AI-native platform for plaintiff-side practices about two years after it launched, and 500 of them had joined within the single quarter in which Anthropic's customer case study reported the figures. The platform is Eve Legal, known as Eve for short. It comes from a legal-industry startup located in North America that builds its product on the Claude Platform.